**From a bug report in Slack to a coding session**

A teammate asks for a code fix in Slack, or a new bug report shows up there. Anyone set up for it can respond by tagging Claude, which automatically spins up a coding session that draws on the surrounding Slack context. The session runs in Claude Code. Anthropic launched this capability as the Claude Code and Slack integration on December 8, 2025, as a research preview in beta.